`ant beta:worker poll` is the command that the host runs in the claude-quickstarts OpenShell demo for Claude Managed Agents. It polls a self-hosted environment, which is a work queue that the user's own machines claim sessions from. Whenever a session is claimed, the poller's `--on-work` script starts the worker inside that session's NVIDIA OpenShell sandbox. Two `ant` CLI commands are therefore involved, one on each side:

```sh
ant beta:worker poll   # on the host
ant beta:worker run    # inside the session's OpenShell sandbox
```